**Bounds on server-sized work in MCP Inspector v2**

MCP Inspector v2 limits work whose size an MCP server controls. Schema patterns from a server are checked with a linear-time matcher under per-pattern and per-schema limits, and a pattern beyond those limits is reported as unverified. Pretty-printing in the content viewer is capped, so a payload over 256 KiB is shown unformatted. The Network log caps the body it records for a streamed response, which prevents a server that streams without end from exhausting the web backend's memory.